Ski resorts' snow-report pages load slowly, and the developer of a powder-alert service tries adding a custom wait time to the settings for page navigation. In the same edit, the click action gets switched off under the shorthand key `click`. The request never reaches Claude.

The `configs` object on the browser use tool (`browser_toolset_20260801`) is strict on three points. Each key must be a real member name, so `left_click` works where the shorthand does not. Each value may hold only `enabled` and `defer_loading`, which rules out a timeout field. And at least one member must stay enabled. Breaking any of these gives `invalid_request_error` from the Claude API.

```json
{
  "type": "browser_toolset_20260801",
  "configs": { "left_click": { "enabled": false } }
}
```

Waiting behavior belongs in the application's own browser automation, which executes every call. Disabling members also lowers the toolset's input-token overhead.